**Must hand-written cURL calls switch to a bearer token?**

*Our cron jobs hit the Claude API with plain cURL and `x-api-key`. I heard API version `2026-10-21` only takes bearer tokens. Do I rewrite them all?*

You can leave that header as it is. The Claude API accepts an API key in either `X-Api-Key` or `Authorization: Bearer <key>`. The thing that changes is the header the clients choose: the Anthropic SDK and `ant` CLI releases for `2026-10-21` send `Authorization: Bearer <key>`, where earlier releases sent `X-Api-Key: <key>`. A request you build by hand moves to the new version through its `anthropic-version` header and can keep the key where it was:

```bash
curl https://api.anthropic.com/v1/messages \
  -H "x-api-key: $ANTHROPIC_API_KEY" \
  -H "anthropic-version: 2026-10-21" \
  -H "content-type: application/json" \
  -d '{
    "model": "claude-opus-5-6",
    "max_tokens": 1024,
    "messages": [{"role": "user", "content": "Hello, Claude"}]
  }'
```